`>=1,<2` is the fallback requirement for `anthropic` 1.x, the Claude API's Python SDK, for cases where published versions cannot be looked up, such as on a machine with no network. It admits releases from 1 up to but excluding 2. Writing it lets the upgrade from 0.x proceed, but nothing has confirmed that a matching release is published, so the pin should be reported as unverified.